**Q: Once we've built an eval suite for our coding agent, I assume we freeze it so the scores stay comparable. Is that what Anthropic recommends?**

A: No. Anthropic's AI-native SDLC playbook says to treat the evals, the suite that tests whether the agent still works to standard, as a live suite. Its reasoning is that as models improve, cases that once discriminated stop doing so, and new cases arising from ongoing monitoring have to be added. Production incidents are one steady supply. Each incident gets an eval, the team that owned the incident writes it, and it remains in the suite afterward as a regression test. Comparison over time comes from logging the runs.